**Q: So my MCP server has `create_basket`, which returns an ID, and `add_item`, which needs that ID. How do the client and the model know those two are connected? Is something flagged automatically?**

Nothing is flagged. SEP-2567 (Sessionless MCP via Explicit State Handles, created 2026-03-11) adds no handle concept to the Model Context Protocol, so `basket_id` is not marked as a state handle (a server-minted ID for cross-call state) for either the client or the model. The link between the output of `create_basket` and the input of `add_item` is inferred from naming and tool descriptions, and it is never declared. In practice, use the name `basket_id` in both tools and say in the description of `add_item` where the value comes from.